A graduate student pasted his Anthropic API key into a `.env` file, ran the command that should create his lab's Slack agent, and found that the key wasn't being picked up.

In the Slack × Claude Managed Agents quickstart from anthropics/claude-quickstarts, provisioning is done by `ant apply`, and that command does not read `.env`. It needs one of two forms of authentication. The first is logging in with the `ant` CLI:

```bash
ant auth login
```

The second is having `ANTHROPIC_API_KEY` exported in the shell. The README notes that `ant auth login` is needed once, and that an API key comes from platform.claude.com. With either in place, the student can run provisioning from the quickstart directory:

```bash
ant apply --yes agents environments
```